A reader opening a Claude Security plugin scan report gets the essentials in its first paragraph: the path, revision, mode and scope that were scanned, the time of the scan, the effort level, and the count of findings by severity, or a statement that none were found. That paragraph sits under the heading "Claude Security results", and after it come Coverage, Findings and What was verified, in that order. The plugin's report spec prescribes this layout for `CLAUDE-SECURITY-RESULTS.md`.